Amara's spreadsheet for a healthcare software deal is finished, but her partners decide from written recommendations. She faces an evening of retyping numbers into paragraphs.

Because Claude built the financial model, she can continue the same conversation and ask for an investment committee (IC) memo. Claude converts the numbers and analysis into a narrative memo that explains the returns, the risks and why the deal makes sense.

The follow-up prompt can name the firm's template and list the sections. Claude Academy's "Build financial models" use case suggests this wording:

```
Take the key insights from this model and create an investment memo. Use our standard IC template from Drive. Structure it with these sections: Deal Overview, Investment Thesis, Returns Summary, Key Risks, Recommendation.
```

Amara can swap in her own template's name and location.